**Questions from a first week with Claude Code**

*Can I run a terminal command without asking Claude to do it?*
Yes. Begin the prompt with `!` to enter shell mode. Claude Code runs the command directly and adds the output to the session, and Claude responds to it.

*How do I invoke a command or a skill?*
Begin the prompt with `/`. For example, `/theme` opens the theme picker.

*Can I switch syntax coloring on or off for code in Claude's responses?*
Open the `/theme` picker menu and press `Ctrl+T`, which toggles syntax highlighting for code blocks. The key has this effect only while that picker is open.

*Do I have to type file paths in full?*
No. Typing `@` triggers file path autocomplete.

*Why does the `@` list show one of my other sessions?*
In sessions with cross-session messaging, Claude Code also suggests your other live sessions on this machine once you type at least one letter after the `@`. Pick one and you can tell Claude to message it. The feature requires Claude Code v2.1.232 or later.

*Why did an emoji appear in my prompt?*
The colon begins an emoji shortcode. A complete `:name:` is replaced by the emoji, and a colon followed by two or more characters brings up suggestions.